One evening a crossword-hint service logs a 529 error saying that redemption is temporarily unavailable. The on-call developer proposes throwing away the refusal's token and resending plainly whenever this message appears.

That would give up a credit that is still usable. Under fallback credit (beta, header `fallback-credit-2026-07-01`), a retry on another model that sends the token is billed at cache read prices. This 529 error keeps the token, and the SDK retries the request. Only a 400 error should cause a step down to a simpler retry, and the Python SDK raises it as `anthropic.BadRequestError`:

```python
try:
    response = client.beta.messages.create(
        model="claude-opus-4-8",
        max_tokens=1024,
        cache_control={"type": "ephemeral"},
        messages=retry_messages,
        fallback_credit_token=token,
        betas=["fallback-credit-2026-07-01"],
    )
except anthropic.BadRequestError:
    ...  # move on to the next, simpler retry
```

Catching only that exception keeps the 529 from triggering the full-price, no-token retry.